`actor_sub` and `actor_iss` are claims that a self-hosted Claude Managed Agents server adds by default to the agent token of a tool call. `actor_sub` carries the subject of the caller that created the session, and `actor_iss` carries the `issuer_url` of the `auth.issuers` entry (an OpenID Connect issuer) that the caller signed in through. Neither shows that the caller approved the call. Setting `agent_identity.actor.enabled` (`CMA_AGENT_IDENTITY__ACTOR__ENABLED`) to `false` leaves both out.